The memory-seed/incidents folder of the "Ship Your First Managed Agent" workshop, in Anthropic's cwc-workshops GitHub repository, holds sample write-ups of past incidents. They describe the workshop's fictional e-commerce stack, not a real system. One file, `2026-03-03-INC-2190-inventory-cold-cache.md`, records the made-up incident INC-2190, titled "inventory p99 latency" and dated 2026-03-03. The term p99 latency means the response time at the 99th percentile. The write-up has four parts in a fixed order: root cause, how the problem was spotted, fix, and lesson.